Two audiences use a museum's exhibit-label drafting tool: curators who want the wording style to stay exactly as they approved it, and the developer, who keeps revising the instructions and wants test runs to pick up each revision.

Claude Managed Agents serves both, because agents are versioned and the `agent` parameter on session creation decides which version runs. A plain string such as `"agent_abc123"` (or `agent.id`) uses the latest version. The object form `{type: "agent", id, version}` pins the session to one specific version. In the TypeScript SDK:

```ts
// Developer testing: latest version
await client.beta.sessions.create({
  agent: "agent_abc123",
  environment_id: environmentId,
});

// Curators: pinned version
await client.beta.sessions.create({
  agent: { type: "agent", id: agent.id, version: agent.version },
  environment_id: environmentId,
});
```

For curator sessions, the app stores the approved version and passes that stored value.